**Keeping a Claude Code `/loop` alive without a terminal**

A `/loop` that should continue with no terminal open needs its session moved to the background first. Backgrounding carries `/loop` tasks into a background session, and that session goes on running with no terminal attached. Otherwise, shutting the terminal or exiting the session halts the runs. The underlying constraint applies to all session-scoped scheduled tasks in Claude Code: nothing fires unless Claude Code is running and idle.